`with_raw_response` on the Python SDK's `AnthropicAWS` client lets a Claude Platform on AWS call return an object with `headers`, from which both request IDs can be read. Calling `parse()` on that object then produces the message.

```python
from anthropic import AnthropicAWS

client = AnthropicAWS()

response = client.messages.with_raw_response.create(
    model="claude-opus-5-6",
    max_tokens=1024,
    messages=[{"role": "user", "content": "Hello!"}],
)

print(response.headers.get("x-amzn-requestid"))  # AWS request ID
print(response.headers.get("request-id"))  # Anthropic request ID

message = response.parse()
print(message.content)
```

The first header is for AWS tooling and AWS support, and the second is for Anthropic support. The platform-specific client is in beta.